A language-learning app needs a practice partner: the learner types a sentence in Spanish, something answers in character as a café waiter, and the exchange goes back and forth. The team's prototype relies on a hand-written tree of canned replies, which breaks whenever a learner says something unexpected.

The Messages API, part of the Claude API, is the endpoint for this job, because it sends messages to Claude for conversational interactions. The app's server makes a `POST /v1/messages` request to `https://api.anthropic.com`.

A direct HTTP request to that path carries authentication (normally `Authorization: Bearer <token>`), an `anthropic-version` header such as `2026-10-21`, and `content-type: application/json`. If the team uses one of Anthropic's official client SDKs, those three headers are sent for them.